`agent_with_overrides` is a selector used when creating a Claude Managed Agents session. It runs a stored agent with some settings replaced for that session only. The road trip planner quickstart in anthropics/claude-quickstarts uses it to swap the model:

```ts
client.beta.sessions.create({
  agent: { type: "agent_with_overrides", id: agentId, model: "claude-opus-5" },
  // ...
});
```

The stored agent is not changed: no copy is made and no new version is published. Besides `model`, the fields `system`, `tools`, `mcp_servers` and `skills` are overridable in the same way.